Upgrade commands for a Docker Compose deployment of Claude Platform MCP tunnels (research preview) cover two jobs: rotating the tunnel token and renewing the server certificate. Run all of them from inside `mcp-tunnel/`, the deployment directory used during installation. A certificate renewal on a host with programmatic access, for example, begins by changing into that directory:

```bash
cd mcp-tunnel
docker compose run --rm setup renew-cert --output=dir:/data
```